The Anthropic Terraform provider (`anthropics/anthropic`) is in beta, and breaking changes are expected. Its `version` argument belongs in the root module, pinned to a minor version:

```hcl
terraform {
  required_providers {
    anthropic = {
      source  = "anthropics/anthropic"
      version = "~> 0.3.0" # replace with the newest minor version on the Registry
    }
  }
}
```

The `0.3.0` here is an example value. Look up the newest minor version on the Terraform Registry and write that one in its place.